**Q: I've always sent the screenshot first and my instruction after it, assuming order is irrelevant. Does it matter for computer use?**

It matters, and the better order is the reverse of yours. In a Claude API request that uses the computer use tool, a user turn's `content` array can hold both your instruction text and a screenshot image. Put the text *before* the image.

The reason is click accuracy: supplying the description of the target before the image is processed improves it. So if you want Claude to click a Save button, build the user turn with the instruction describing that button as the earlier item in `content`, and place the screenshot of the desktop after it.